Two conditions make Anthropic's API an Eligible Service under HIPAA on this provider: the HIPAA configuration must be turned on, and the organization must hold a business associate agreement (BAA) with Anthropic. The choice between Hosted on Azure and Hosted on Anthropic changes neither condition. Claude Code and Cowork stay ineligible there regardless of the configuration. The provider in question is Microsoft Foundry, one of the inference providers for Claude Desktop on third-party (3P), the deployment mode that routes model inference through a provider the organization configures.